The claims subagent in the support-desk example of anthropics/single-agent-loop-kit was given the verdict "keep", with high confidence, by the 2026-10-08 audit. According to the plan, an outside insurer in the example, Harbor Mutual, owns the prompt and requires the claim record to be the customer's own conversation with its agent. The agent is also multi-turn with the user. Its prompt is left untouched, and `handoff_to_claims` and `ClaimsSession` stay in the orchestrator.